**`enable_file_checkpointing` in the Python Claude Agent SDK**

`enable_file_checkpointing` is a `ClaudeAgentOptions` setting that tracks an agent's file changes so they can be rewound later. It is configured together with two other options:

```python
options = ClaudeAgentOptions(
    enable_file_checkpointing=True,
    permission_mode="acceptEdits",
    extra_args={"replay-user-messages": None},
)
```

Here `permission_mode="acceptEdits"` accepts edits without prompting, and `replay-user-messages` delivers the user message UUIDs that act as restore points. Tracking covers changes made through the Write, Edit and NotebookEdit tools. A rewind doesn't undo a Bash command's change unless the main conversation had already edited that file with a tool such as Write or Edit.